**What Claude builds from an uploaded consulting case**

Given an uploaded consulting case and a request to set up a practice scenario, Claude builds a complete practice environment. It has two components. One is a spreadsheet model holding the data extracted from the case along with analytical frameworks. The other is structured guidance that tells the learner what to analyze and how to approach the recommendation.